**Checking zero data retention for a Claude Console organization**

For a Claude Console organization, the Claude Compliance API shows whether an organization-level zero data retention arrangement for the API is in place with Anthropic. The information arrives in the `SettingRetrieveResponse` object from the "Get effective organization settings" endpoint. Claude Console organizations are the ones for which this item, the API zero data retention setting, is reported.